**Q: Our MCP server only speaks SSE. I assume that means we have to rewrite it before a Claude Managed Agents agent can use it?**

No rewrite is needed for that reason. Claude Managed Agents, Anthropic's hosted agent harness, connects to remote MCP servers over HTTP using the streamable HTTP transport. The SSE transport is deprecated, but servers that only speak SSE still work through an automatic fallback.

A private server is a separate matter. Claude Managed Agents reaches private MCP servers through MCP tunnels. As of September 2026, MCP tunnels are a limited research preview, so you have to request access before you can use them.